**Hiring partway through a Claude Enterprise annual term**

An organization that grows in the middle of its annual term pays for extra seats only for what remains of the billing cycle, because the price is prorated. That prorated amount is charged immediately, not held until renewal. This is how new seats work on a Claude Enterprise plan, where they can be added at any point in the term.